Menus are what a small startup translates with Claude, and its developer never undoes an edit. Each new prompt rule goes on top of the last, including the ones that did nothing useful, and he can no longer say which rule helps.

Eval hill-climbing, run through `/claude-api hillclimb`, gives him two triggers for reverting. The eval cases are divided into a train split, whose failures an analyzer reads to suggest changes, and a test split that measures the real result. If train improves while test does not, the edit has overfit to the menus the analyzer studied, so it comes out and the following round attacks the problem from a different angle. If the round gets worse on train as well, it also comes out. The revert is made before the next round begins, so later changes are never built on a bad one.